`context-1m-2025-08-07` is a value of the `anthropic-beta` request header that an LLM gateway has to accept in certain Claude Desktop 1M context setups. The requirement applies where the administrator uses `supports1m`, or marks a model as supporting 1M tokens in the gateway's model list. In those setups, Claude Desktop sessions that use the 1M window should carry this value on their requests.